Mock interviews at a university careers office run in fixed slots, and the coordinator, Aisha, wants a Zoom call that is still in progress to be closed from her dashboard when the slot is over. Her developer first reaches for a DELETE request, but the Zoom plugin for Claude's meeting-automation guide uses a different operation for a meeting that is live. It sends an HTTP PUT to the meeting's status address, `https://api.zoom.us/v2/meetings/{meetingId}/status`, with the body `{ action: 'end' }` and a Bearer access token:

```javascript
async function endMeeting(meetingId) {
  await axios.put(
    `https://api.zoom.us/v2/meetings/${meetingId}/status`,
    { action: 'end' },
    { headers: { 'Authorization': `Bearer ${accessToken}` }}
  );
}
```

The guide keeps the two cases apart: DELETE on `/meetings/{meetingId}` removes a meeting, while PUT on `/meetings/{meetingId}/status` with the `end` action stops one that is running.